**Worked example: one request to a competitive-analysis research agent**

Anthropic's guide "Skills explained" (March 5, 2026) builds an example research agent and activates it with this request: "Analyze how our top three competitors are positioning their new AI features and identify gaps we can exploit". Five building blocks contribute:

1. **Project context.** Claude accesses the research documents uploaded to the Project and follows the project instructions.
2. **MCP connections.** Through the Model Context Protocol, an open standard for connecting AI assistants to external systems, Claude searches Google Drive for recent competitor briefs and pulls GitHub data.
3. **Skills.** A Skill is a folder of instructions, scripts and resources that Claude loads when relevant. Here the competitive-analysis Skill supplies the analytical framework.
4. **Subagents (in Claude Code).** These self-contained agents have their own context and tool permissions. One named market-researcher gathers industry data, and one named technical-analyst reviews technical implementations.
5. **Prompts.** The user steers in conversation, for instance: "Focus especially on enterprise customers in healthcare".

The guide's sample Skill, a Google Drive navigation Skill written for an example company, sets out five research steps. Claude identifies the topic category (product, market or customer), searches the relevant folder with targeted keywords, and retrieves the 3-5 most recent or relevant documents. It then cross-references them with the `/Strategy & Planning/` folder for context and cites sources with file names and dates.

The technical-analyst subagent, intended for technical competitive analysis, has the tools Read, Bash and Grep. Its prompt directs it to review public repositories and technical documentation, assess architecture patterns and technology stack, evaluate scalability and performance approaches, and identify technical strengths and limitations. The prompt ends by asking for actionable technical insights that inform product decisions.